**Changing the page size when listing a Bundle's Slack targets**

Twenty items per page is the size a caller gets by default from `GET /v1/organizations/claude_tag/bundles/{bundle_id}/targets`, the Claude API's beta List Bundle Targets endpoint for Claude Tag. Any size from 1 up to a maximum of 100 can be requested. A developer who wants 50 Slack channels and workspaces at a time, for example, appends `?limit=50` to the URL. The optional query parameter responsible for this is `limit`.